For a company that owns its Slack workspace through an Enterprise Grid, Claude's Slack app has to be installed on the Grid before a channel can be set up with the Claude Tag API (beta, Claude Enterprise organizations only). Otherwise the requirement is that the workspace has the app. The channel itself must also be unarchived, located in that workspace, and visible to the app. Failing any of these checks yields `404`, so they are the first thing to review in Slack when that status comes back from Set Up Slack Channel.